Enterprise Search, a plugin from Anthropic designed primarily for Cowork (Anthropic's agentic desktop application) and also usable in Claude Code, has a stated philosophy: it treats all of a company's tools as one searchable knowledge base. Its README sums up the approach as "One query, all sources, synthesized results." A single question goes out to every connected source, and what returns is a combined answer. The README also argues that a company's knowledge shouldn't be locked in silos and that users should be able to search everything at once.